A second-year graduate student in microbiology has three half-formed thesis ideas and one experiment that has stalled. She wants help deciding where to spend her time, and help with running an analysis would not answer that question.

The scientific-problem-selection skill covers this kind of need. It belongs to the bio-research plugin in Anthropic's GitHub repository anthropics/knowledge-work-plugins, and its instructions for Claude are in `bio-research/skills/scientific-problem-selection/SKILL.md`. The skill is for scientists who need help in four areas: research problem selection, project ideation, troubleshooting stuck projects, and strategic scientific decisions. Her thesis choice falls under the first two areas, and her stalled experiment falls under the third.

The bio-research plugin can be used with Cowork or installed directly in Claude Code. She can then describe either her ideas or her stalled work in conversation.